**I create the Claude Platform on AWS client with no credential arguments, expecting my EC2 instance's credentials to be used, yet requests go out with a bearer header. Why?**

Most likely `ANTHROPIC_AWS_API_KEY` is set in the environment, and it outranks the default AWS chain. The client resolves authentication in this order (Python argument names shown):

1. `api_key` argument: `Authorization: Bearer` header
2. `aws_access_key` plus `aws_secret_key` arguments: AWS SigV4 signing
3. `aws_profile` argument: SigV4 with a named profile
4. `ANTHROPIC_AWS_API_KEY` environment variable: `Authorization: Bearer` header
5. Default AWS credential provider chain: SigV4

Anything passed at client creation comes first. You passed nothing, so step 4 is reached before step 5, where EC2 instance metadata lives. Unset the variable to let the client reach the default chain.